Claude Academy's AI Capabilities and Limitations course offers four kinds of concrete change that a learner can make to their AI practice. They are a verification step, a standing-context setup, a checkpoint, and a habit of stating the goal and not just the format. The list appears in the course's closing exercise, where the learner picks one task and one change to make that week.